**Questions and answers about adopting `mcpdo`**

*Is there a separate package for `mcpdo`?*
No. This experimental Model Context Protocol (MCP) client is a second bin in `@modelcontextprotocol/inspector`. Run `npm install -g @modelcontextprotocol/inspector`, or skip installation with `npx -p @modelcontextprotocol/inspector mcpdo --help`.

*Where is the definitive list of commands?*
`mcpdo help` and `mcpdo <command> --help` print the full, authoritative set of commands and flags.

*Should our CI checks move from `mcp-inspector --cli` to `mcpdo`?*
CI assertions are what `mcp-inspector --cli` is best for: it connects, runs one `--method`, disconnects and keeps no state, which suits one JSON blob per run. `mcpdo` keeps named connections in a daemon and is best for exploring a server, for agent tool use, and for multi-step flows over one session such as tasks, subscriptions and elicitation.

*Can `mcpdo` use the servers already saved for the other Inspector clients?*
Yes. It treats the catalog of server entries the same way they do, defaulting to `~/.mcp-inspector/mcp.json`, with `--catalog` or `MCP_CATALOG_PATH` as overrides.

*Which command adds a server to the catalog?*
None does. Open the catalog file and edit it.

*What happens to a long-lived connection when its transport drops?*
It heals itself. After an HTTP session expires or a stdio child process exits, `mcpdo` dials again on next use with the stored credentials, and you do nothing. Only an `auth_required` error calls for running `mcpdo connect` again.